**Q: During prospect intake in Claude for Financial Advisors, `ListConnectors` said "No installed connectors found". That proves nothing is connected, doesn't it?**

It doesn't. According to the prospect-intake skill in Anthropic's plugin, `ListConnectors` can give that answer even in a session with several live, working connectors. In some clients it renders a user-facing card and returns no data at all. The skill therefore has Claude treat an empty result as "unknown", never as "nothing is connected". In its words, the call "explains a gap, it never establishes one." The check that decides is Claude's own tools: a system is connected if its tools are in Claude's tool list or come back from a `ToolSearch` by the system's name.